**`usageAnalytics.list` and `costAnalytics.list`**

`usageAnalytics.list` and `costAnalytics.list` are the IAM permissions that the Usage and Cost Analytics API (beta) needs on Claude Models on Google Cloud (Anthropic managed). The first is required for the `/usage` endpoint, which reports token and request counts. The second is required for the `/cost` endpoint, which reports cost in USD. Both endpoints are available on this platform and are called through the organization-level base URL, with Google Cloud credentials taking the place of an Admin API key.